**Decision Guide: Who Has Authority Over an MCP Question?**

The Model Context Protocol (MCP) project arranges its technical roles in a hierarchy comparable to those of Python and PyTorch. Match your question to the role whose scope covers it.

**You want to report a problem or offer a patch.** That is Contributor work. Contributors file issues, make pull requests and take part in discussions.

**The question concerns one SDK, the documentation or a single Working Group** (a group that develops concrete solutions). A Maintainer stewards each such area, has write access to its repositories and decides independently within it. Maintainers escalate to Core Maintainers when needed.

**The question touches the MCP specification or the project's overall direction, or it is a dispute.** Core Maintainers handle these. They can overturn a Maintainer's decision with a veto, which takes a majority vote, and they appoint or remove Maintainers. Although they hold admin access to all MCP repositories, they follow the same pull-request workflow as outside contributors.

**A final ruling is needed.** Lead Maintainers, known as BDFL (Benevolent Dictator for Life), hold final authority and can veto any decision by Core Maintainers or Maintainers. Appointing and removing Core Maintainers falls to them, and they are administrators on all project infrastructure. They belong to the Core Maintainer group themselves and are expected to explain their reasoning publicly.

**You need to know who counts as the MCP Steering Group.** It consists of Maintainers, Core Maintainers and Lead Maintainers together. Two further project roles, Member and Community Moderator, sit outside it.